Before Claude Code managed settings go out to a whole fleet, they should be tried on one machine, according to the README of the MDM (mobile device management) deployment examples in the anthropics/claude-code repository. The thing to look for is an entry under **Setting sources**, for example `Enterprise managed settings (HKLM)` on Windows or `Enterprise managed settings (plist)` on macOS. The Claude Code command that shows this list is:

```
/status
```